For months, Viktor's build logs carried a deprecation notice each time his ticket-triage tool handed Claude a Python class describing the answer it wanted. He had put a rewrite on his to-do list. After upgrading the Anthropic Python SDK from 0.x to v1, the notice vanished, and he wonders whether the call is still correct.

It is. In 0.x, `beta.messages.parse()`, `beta.messages.stream()` and `beta.messages.tool_runner()` emitted a `DeprecationWarning` when a class was passed as `output_format=`. In v1 that warning is gone, because the class form is now the only form those helpers take. A call like this one needs no rewrite, where `Order` is the class describing the output:

```python
client.beta.messages.parse(..., output_format=Order)
```

If Viktor ever has a raw schema dict instead of a class, he passes it as `output_config={"format": {...}}`, not as `output_format=`.